**Claude Opus 5, Sonnet 5.5, and Opus 5.5 as Auto mode classifiers**

An administrator of Claude Desktop on 3P who tries to run the built-in Auto mode safety check on Claude Opus 5.5, Claude Opus 5, or Claude Sonnet 5.5 gets the same result as one who configured no model. Any ID naming one of them is disregarded by Claude Code, which then makes its usual selection. These three models therefore don't belong in `autoModeClassifierModel`, the key that sets the classifier model for tasks and Code sessions.